A no-code agent builder shows small labels beside each tool that customers can drag onto the canvas, including where the tool runs and its data-retention status. The developer adding shell access for Claude needs the right text for both labels.

For the Claude API's bash tool (`bash_20250124`), the first label is "client-side": the tool runs in the developer's environment, where the application executes the commands that Claude requests. The second label is "ZDR eligible", with ZDR standing for zero data retention. That eligibility comes with a condition, because restrictions apply to Covered Models. A plain "eligible" badge would drop the exception, so the developer attaches a note stating that Covered Models are subject to restrictions, which matters in a builder whose customers choose among several Claude models.